**`incomplete` and `incomplete_content` (Anthropic Ruby SDK, beta)**

`event.incomplete` marks a content block that was cut off. It applies to `client.beta.messages.stream` in the Anthropic Ruby SDK with `resumption` enabled and the `resumption-2026-10-08` beta, where a response can stop in the middle of a block. On that block's `ContentBlockStopEvent`, `incomplete` is `true` and `event.content_block` is an `incomplete_*` block, such as `incomplete_tool_use`. `stream.accumulated_message` keeps the block in `incomplete_content`, not in `content`.

```ruby
stream.each do |event|
  case event
  when Anthropic::Streaming::ContentBlockStopEvent
    puts("cut off: #{event.content_block}") if event.incomplete
  end
end
```